An integration engineer at an accounting group has been handed a request to make the company's iManage documents available to Claude. He expects two chores: writing another one-off bridge between systems, and copying large batches of files into a second location that he would then have to maintain.

The iManage Work listing in the Claude marketplace addresses both. It says that the iManage Work Connector for MCP replaces custom integrations with one open protocol, MCP. It also says that the connector keeps documents in iManage, without bulk exports or replication. Going by those claims, the engineer would connect Claude through the single protocol instead of building his own link, and the files would stay where they are, with no mass export and no duplicate store.